`The answer is (` is a prefill, the final `assistant` message of a Claude Messages API request, that stops just before a multiple-choice letter so Claude writes the letter first. This Python SDK example uses Claude Opus 4.5, which is deprecated on Anthropic-operated platforms:

```python
import anthropic

message = anthropic.Anthropic().messages.create(
    model="claude-opus-4-5-20251101",
    max_tokens=1,
    messages=[
        {
            "role": "user",
            "content": "What is Latin for ant? (A) Apoidea, (B) Rhopalocera, (C) Formicidae",
        },
        {"role": "assistant", "content": "The answer is ("},
    ],
)
print(message)
```

The response's `text` is `C`. Raise `max_tokens` for longer answers. Only Claude 4.5 and earlier models accept a prefill.